**Why Claude has grown quieter in a channel**

If Claude used to volunteer answers in a channel and now does so less often, one possible reason is that members have been ignoring those answers. Claude Tag keeps track of whether people act on the replies it posts without a tag, and it cuts back where they go unused. That record is kept in the channel's memory.